**From raw single-cell data to filtered data and plots**

Getting from an unchecked single-cell RNA-seq dataset to filtered data starts with measuring count depth, gene detection and mitochondrial, ribosomal and hemoglobin content. Outlier cells are then filtered permissively with MAD thresholds on counts, genes and mitochondrial percentage, after which genes seen in few cells are dropped. Before/after plots carrying threshold overlays come last. The script that follows this order is `qc_analysis.py`, shipped with the single-cell-rna-qc skill in the Bio-Research plugin of Anthropic's anthropics/knowledge-work-plugins repository.